Switching platforms does not change the release stage of Anthropic's managed agent infrastructure. A developer on Claude Models on Google Cloud (Anthropic managed) gets a beta, and so does a developer on Claude Platform on AWS, on Amazon Bedrock, or on the Claude API. Those four make up the full set of platforms supporting Claude Managed Agents, which carries beta status on each one.